A script-style header at the top of `Program.cs` breaks the build of a project that already has a `.csproj`. This affects developers who call the Claude API with the Anthropic C# SDK and start the file with a `#!/usr/bin/env dotnet` shebang or a `#:package Anthropic@*` directive. Both lines are syntax for .NET file-based apps, and they fail when the file is compiled via the project file. The file should open directly with its `using` statements, then continue with top-level statements. With either line left in, the compiler reports `CS1024: Preprocessor directive expected`.

```csharp
// First lines of a plain Program.cs
using System;
using Anthropic;
```